**Migrating Claude for Microsoft 365 users to keyless Foundry sign-in**

Keyless sign-in replaces a shared Microsoft Foundry API key with each user's Entra ID token. Moving existing Claude Office add-in users to it takes three steps, in this order:

1. Deploy the updated manifest and wait until it reaches those users.
2. Ask them to log out and sign in again. Tell them beforehand that logging out deletes saved Claude for Outlook conversations and writing style.
3. Regenerate the key in Azure Portal under Keys and Endpoint, so that a stored copy no longer works.